**Does the user's question need some special treatment before searching, or a different function than the document chunks got?**

In the RAG (retrieval-augmented generation) implementation from Claude Academy's "Building with the Claude API" course, the question goes through the same helper as the chunks. Step 4 calls `generate_embedding`, this time with one string:

```python
user_embedding = generate_embedding("What did the software engineering dept do last year?")
```

That Python helper accepts either a list of strings, which is how the chunks were embedded, or a single string, as with this question. The result, `user_embedding`, is the question's numeric representation, and step 5 passes it to the vector store's search to find the most similar chunks.